A file with no name cannot be swapped for another between the moment a command is wrapped and the moment it runs. That rules out substitution by a sandboxed command, by another same-user sandbox able to write tmpdir, or through renaming a parent of `TMPDIR`. Reaching `/proc/<wrapping pid>` is closed off too, since each library-started sandbox gets a separate PID namespace and fresh `/proc`. One case stays uncovered: a same-user process outside any sandbox can read the pending data via `/proc`, gaining nothing beyond the wrapper's memory it could already read. This is how Anthropic Sandbox Runtime (srt) passes oversized Linux profiles to bubblewrap, through an `O_TMPFILE` file.